A scheduler glitch fired twice, and a knitting-pattern store ended up with two identical bulk jobs asking Claude to rewrite its pattern summaries. The Ruby developer has to see which jobs exist and stop the extra one.

These jobs are Message Batches, and the Claude Ruby SDK has a call for each need. `client.messages.batches.list.auto_paging_each` iterates over existing batches, and `client.messages.batches.cancel` stops one, given its ID:

```ruby
client.messages.batches.list.auto_paging_each do |batch|
  puts "#{batch.id} #{batch.processing_status}"
end

client.messages.batches.cancel(duplicate_id) # the extra batch's id
```

The status printed is a Symbol, with `:ended` marking a finished batch. Any code in the store that reads results through `results_streaming` should be ready for `:canceled` as a result type, alongside `:succeeded`, `:errored` and `:expired`.